**Fields of a Microsoft Purview Information Protection label (Inference hooks)**

A Microsoft Purview Information Protection (MIP) label in an Inference hooks file frame is an object with three fields. `type` is the string `"mip"`. `label_id` is a string holding the label's GUID. `entra_tenant_id` is a string or `null`, giving the GUID of the tenant that the label names. Both GUIDs are lowercase with no braces.

```json
{
  "type": "mip",
  "label_id": "33333333-3333-3333-3333-333333333333",
  "entra_tenant_id": "44444444-4444-4444-4444-444444444444"
}
```

`null` appears when the label doesn't name exactly one tenant as a GUID. File checks are in beta for Claude Enterprise organizations.